Halfway through a long research conversation in a recipe-writing app, the agent keeps pulling in pages from a low-quality content site. The developer's workaround is to abandon the conversation and start again with stricter settings.

Claude Managed Agents allows the change in place. A session is a stateful interaction with an agent, and `sessions.update()` can change `agent.tools` and `agent.mcp_servers` on one that already exists. That covers permission policies as well as the per-tool web settings, such as `allowed_domains` and `blocked_domains`. An updated domain list applies to the rest of the session.

The developer waits until the session is `idle`, or interrupts it if it is running. Next comes a `GET` of the session, an edit that puts the unwanted site in the web tool's `blocked_domains`, and a `POST` of the complete `tools` array, because the submitted array replaces the old one in full. In the Python SDK the call is `client.beta.sessions.update()`.